Multiagent sessions in Claude Managed Agents (beta) carry the `web_fetch` URL rule across agents: a URL that comes from another agent can be opened only if that agent received it through an accepted source, such as a user message or a web search result. The result of a custom tool called directly is one of those accepted sources (outside results marked `is_error: true`). It stays accepted even when Claude authored the text, as happens with a tool that returns its own input.